**I want to build the Console trace link for my Claude Managed Agents sessions automatically. I assumed I could read the workspace off the session response, but I can't find it. Which field is it?**

No such field exists. The session response doesn't include a workspace, and the Anthropic Console has no session route that works without one, so you must supply it yourself in this URL:

```
https://platform.claude.com/workspaces/{workspace}/agents/sessions/{session_id}
```

The right value is the workspace that the API key belongs to. The literal `default` is correct only when that workspace is your organization's Default workspace. For any other workspace, substitute the workspace's ID. You can read the ID from the URL bar while you're in the Console, or expose it as a config value kept alongside the API key so your code can fill in the link.